A sales operations specialist has read a draft email to a hospital contact, likes it, and now wants the record in the company's CRM without retyping the details. In the XO Medtech plugin for Claude, the `push-approved-to-crm` skill handles this. It approves the contact's outreach email in XO Medtech, then sends three things to the organization's connected CRM: the contact, their company, and the email. The skill asks for the user's confirmation at each step, so the specialist confirms the approval and confirms the transfer as they come up. The CRM it sends to is the one the organization has connected.